The `/kb-article` skill in the customer-support plugin of Anthropic's knowledge-work-plugins repository names four situations in which an existing knowledge base article should be updated rather than a new one created. The first is when the product changed and the steps need refreshing. The second is when the article is mostly right but missing a detail. The third is when feedback indicates that customers are confused by a specific section. The fourth is when a better workaround or solution was found.